The NIH/FDA clinical trial protocol template in Anthropic's anthropics/healthcare repository includes customizable example text in Section 10.1.9.1 about the data capture system. Clinical data, including adverse events (AEs), concomitant medications and expected adverse reactions data, and clinical laboratory data will be entered into a 21 CFR Part 11-compliant system provided by the Data Coordinating Center. Placeholders let authors name the system and the center. The system includes password protection and internal quality checks, such as automatic range checks, to identify data that appear inconsistent, incomplete or inaccurate. Clinical data will be entered directly from the source documents.